**Abency: one connection between Claude and a marketing agency**

Abency is a plugin listed in the Claude marketplace at claude.com/marketplace/plugins/abency. Its listing is written in Spanish and opens with the tagline "Gestiona todas las marcas de tu agencia desde Claude", which translates as "manage all your agency's brands from Claude". The plugin connects Claude to a marketing agency. Through a single connection, the agency's brands are all managed in natural language, without opening any dashboard.

The intended users are named directly. Abency is designed for agencies and for community managers who want to operate faster from Claude.

Social media publishing shows how the idea applies to that audience. With Abency, a user can create and schedule posts from Claude on five networks: Facebook, Instagram, LinkedIn, TikTok and YouTube. Among the plugin's tools, three carry "post" in their names: `create_post`, `delete_post` and `get_post_status`.

Because one connection covers many brands, the listing also addresses how access is bounded. It makes two claims. The first is that each Abency token is limited to the user's organization. The second is that there is strict isolation between brands ("aislamiento estricto entre marcas"). Both statements come from Abency's marketplace listing. Read together, they describe a single connection that is scoped to one organization, inside which the individual brands are kept separate from one another.